An agent that fires on a schedule needs no application code that sends a kickoff on each run, so its runtime side contains no session loop. In Claude Managed Agents, the schedule is defined once alongside the other setup work. One route adds `deployments/<name>.md` to the `ant apply` command that syncs the agent and environment files. The SDK route, available where the installed version exposes the beta deployments surface, waits until the agent ID and environment ID exist and passes `async_tools`, `initial_events` and `schedule` to `deployments.create()`.